**`stop-hook-nudge.sh` and the Bash sandbox**

`stop-hook-nudge.sh`, the reference Stop hook for Claude Code self-hosted environments (public beta, Team and Enterprise plans), runs outside Claude Code's Bash sandbox, as hooks do. For that reason, the current script's git calls skip some git features that can start a program named in the checkout's git settings:

```sh
GIT_OPTIONAL_LOCKS=0
export GIT_OPTIONAL_LOCKS
git() { command git -c core.fsmonitor= -c core.hooksPath=/dev/null "$@"; }
```

They don't skip every such feature. Don't count on the sandbox alone; isolate sessions by hardening your deployment.